An IT administrator hands out x64 Linux virtual machines to a team of analysts. The host hardware is recent, yet Claude Code dies with `Illegal instruction` inside the guests, and she can't see why a modern processor would reject it.

On x64 Linux, the Claude Code native binary requires SSE4.2, a CPU instruction set. Older processors don't have it, and a virtual machine can hide it from the guest system. She can test for it from inside a guest:

```bash
grep -m1 -ow sse4_2 /proc/cpuinfo
```

An empty result means SSE4.2 is missing on that machine, which explains the crash. No native-binary workaround exists, and installing Claude Code by another method delivers the same binary, so reinstalling won't change the outcome. The same error can also come from an architecture mismatch, which she can check with `uname -m`.